Defining a visual system, tokens and named screens with their states is work that Thinh Le's Harness Loop plugin places ahead of building any interface component. The role agent responsible renders the designs it produces and checks them itself. As owner of stage 1 in the plugin's five-stage process for AI coding agents, that agent is called `designer`.